**Q: No `scc` or `lizard` on this machine. What do I lose in code-modernization?**

You lose precision. Check 2 of the plugin's `modernize-preflight` command tests each analysis tool with `command -v`, notes its version, and reports what degrades without it.

The assess command uses `scc`, or `cloc` as an alternative. Without either, lines of code (LOC) and complexity fall back to `find` + `wc`, and the COCOMO index gets coarser. `lizard` is used by `assess --portfolio`, and without it complexity is estimated from counts of decision keywords. For anything missing, Claude is told to give your platform's install one-liner.